**The proxy does not rewrite paths**

Whatever path you put in a tunneled URL arrives at the upstream Model Context Protocol (MCP) server unchanged, since the proxy of an MCP tunnel on Claude Platform (research preview) passes it along as is. The server therefore dictates the value. It might be `/`, a custom path given in that server's documentation, or `/mcp` for FastMCP's `streamable-http` transport. The tunnel shapes the host portion, which takes the form `<subdomain>.<your-tunnel-domain>`, for example `docs.<your-tunnel-domain>`.